Shoppers at a hardware store kiosk tap suggested follow-up questions while Claude's answer is still appearing on screen. Fast tappers trigger a 404; slow ones never do.

The kiosk streams its responses on a message thread, the Messages API beta (header `message-threads-2026-08-12`) that keeps the conversation on the server and lets each continue request point at the previous response through `previous_message_id`. In a stream, the response `id` arrives early, in the `message_start` event, and the kiosk was using it at once. A continue request sent before `message_stop` can return a 404.

Record the `id` at `message_start`, hold any tapped question until `message_stop` arrives, and then send it with:

```json
"thread": {"type": "continue", "previous_message_id": "<previous response id>"}
```

Keep your own copy of the conversation too. Threads are best-effort, so a 404 `thread_not_found` can have other causes, and replaying in a new create request is the fix.